**Q: Is there a way for a hook to know that my local Claude Code session is connected through Remote Control, and which session that is?**

Yes, on Claude Code v2.1.199 and later. While the local session has an active Remote Control connection, Claude Code sets the environment variable `$CLAUDE_CODE_BRIDGE_SESSION_ID` to the Remote Control session ID. Hook handlers run with Claude Code's environment, so a command hook can read it:

```bash
if [ -n "$CLAUDE_CODE_BRIDGE_SESSION_ID" ]; then
  echo "Remote Control session: $CLAUDE_CODE_BRIDGE_SESSION_ID"
fi
```

Don't confuse it with `$CLAUDE_CODE_REMOTE`, which is `"true"` in remote web environments and isn't set in the local CLI. The bridge variable describes a local session with a Remote Control connection.